**Decision guide: Remote Control or a cloud session for a long Claude Code task**

Both options keep a task moving while you're away, and both can be steered from a phone or a browser. Remote Control keeps Claude running on your machine; a cloud session runs it in a cloud VM from a fresh clone of your repository. Because the location settles what Claude can reach and what survives a closed laptop, four questions decide the choice.

| Question | A yes points to |
|---|---|
| Is the work already under way in a terminal session? | Remote Control |
| Does the task need something that exists only on your machine? | Remote Control |
| Must the computer close or shut down before the task is done? | Cloud session |
| Do you want several tasks in parallel, or a task on a repo you haven't cloned? | Cloud session |

A cloud session also fits when you want to begin with no local setup. For work already in progress, run `/remote-control` in that session; an existing session can't be pushed to the cloud from the terminal.

**When the answers conflict**

- *The task needs something local, and the machine can't stay on.* Neither option fits yet. If the missing piece is code or configuration, push it to the repo and use a cloud session. If it is a database on your laptop or an interactive sign-in, find a way to leave the computer on.
- *Work is in progress in a terminal, and the computer has to close.* Push what's finished, start a new cloud session, and describe the remaining work.

"I need to steer it from my phone" decides nothing, since that holds for both options.